**Submitting, viewing and removing batches of Message requests**

Message creation requests can be sent to the Claude API together as a group, which the beta reference calls a Message Batch. Submitting such a group is a POST to `/v1/messages/batches`. To see every batch in a Workspace, newest first by creation, a client makes a GET request to that same path. Removing one takes the DELETE method with the batch's ID in the path: `DELETE /v1/messages/batches/{message_batch_id}`.